Kofi writes embedded firmware on an old lab machine. He updated Claude Code past v2.1.301 to get rid of odd leftover characters, yet `>0q` still appears at startup and `>4m` after exit.

Those characters are the ends of two Claude Code control sequences, printed by terminals built on a VTE library older than 0.53. Claude Code v2.1.301 or later skips the sequences when it identifies such a terminal. When the text remains, the next step is to print the VTE version from the terminal's shell:

```bash
echo $VTE_VERSION
```

On a VTE-based terminal, a result below `5300` means a library older than 0.53. Kofi should then update or replace the terminal to get VTE 0.53 or later. Otherwise, he should turn to general help, such as running `/doctor` for a setup checkup.